**`Ubuntu's AppArmor restriction on user namespaces stops bubblewrap here`**

This Claude Code error concerns bubblewrap, a package that Bash sandboxing needs on Linux. The restriction it names is on when this command returns `1`:

```bash
sysctl kernel.apparmor_restrict_unprivileged_userns
```

With it on, bubblewrap can also print `setting up uid map: Permission denied` or `loopback: Failed RTM_NEWADDR: Operation not permitted`. For as long as the restriction stops bubblewrap, Claude's shell commands run unsandboxed, unless the `sandbox.failIfUnavailable` setting is on.